**Is there a way to pull our organization's security controls through an API instead of checking them by hand?**

Yes. The Claude Compliance API has a security posture endpoint that gets an organization's security controls together with their current results. It is a GET request, and the organization is identified in the path:

```
GET /v1/compliance/organizations/{organization_id}/security_posture
```

Replace `{organization_id}` with the ID of the organization whose controls you want. The reply is a `SecurityPostureRetrieveResponse` object, which captures the controls and their results at one moment. The controls themselves arrive in its `controls` array, and its `evaluated_at` field gives the time at which every control was evaluated.